**Finding out why a dream failed**

Codes like `timeout` and `internal_error` tell a program why a dream ended in failure, and an accompanying explanation is written for people to read. A dream is the Claude API's beta job for producing a reorganized memory store from past sessions. The code is in `type` and the explanation is in `message`, and both exist only when the dream's `status` is `failed`. They are the two members of the dream's `error` field, which is `null` in every other state:

```json
{
  "status": "completed",
  "error": null
}
```